Secret fields on vault credentials in Claude Platform on AWS are write-only. A principal that fetches a vault with `GET /v1/vaults/{id}`, lists its credentials with `GET /v1/vaults/{id}/credentials`, or opens one with `GET /v1/vaults/{id}/credentials/{id}` does not receive the secret values in the response. Those three reads, including the listing of credentials inside a vault, are all authorized by the AWS IAM action `aws-external-anthropic:GetVault`.